Base64 encoding is the only way to include an image in a message to Claude, according to the Claude Academy course on Claude with Google Cloud's Vertex AI. The image file is converted into a base64 text string, and that string goes in the `data` field of an image block whose source type is `base64`. In the Python example below, `image_bytes` holds the encoded string.

```python
{
    "type": "image",
    "source": {
        "type": "base64",
        "media_type": "image/png",
        "data": image_bytes,
    }
}
```